**Comparing five record types in the Zoho Books plugin**

The Zoho Books plugin in the Claude marketplace lists a different set of tools for each kind of business record. A tool here is a named operation whose first word is its verb. The table sets five record types against the five verbs that appear in the plugin's tool names, and a dash means that the marketplace listing names no such tool.

| Record | get | list | create | update | delete |
|---|---|---|---|---|---|
| Purchase order | `get_purchase_order` | `list_purchase_orders` | `create_purchase_order` | `update_purchase_order` | – |
| Sales order | – | `list_sales_orders` | `create_sales_order` | – | `delete_sales_order` |
| Estimate | – | – | – | `update_estimate` | `delete_estimate` |
| Invoice | `get_invoice` | `list_invoices` | – | – | – |
| Expense | `get_expense` | – | – | – | – |

Purchase orders have the widest coverage of the five, with four tools spanning create, update, get and list. Sales orders have three. Both order types have a create tool and a list tool, but they differ on the rest: only purchase orders have get and update tools, and only sales orders have a delete tool.

Estimates appear with two tools, one named for updating and one for deleting. Invoices also have two, although theirs are named for getting and listing. Expenses have the narrowest coverage, a lone `get_expense`.

The listing cautions that Anthropic cannot verify that a developer's tools won't change, which applies to the set shown in this table.